The `cold-start-interview` skill of the `employment-legal` plugin (anthropics/claude-for-legal) saves its result, the completed practice profile, to a fixed config path and creates any missing parent directories on the way:

```
~/.claude/plugins/config/claude-for-legal/employment-legal/CLAUDE.md
```

The layout of that profile comes from a template, which the skill uses as the section scaffold. The template is located at:

```
${CLAUDE_PLUGIN_ROOT}/CLAUDE.md
```